# Setup checklist: personalizing Claude Code after the December 2025 releases

Each item lists an option and the Claude Code version that introduced it.

- [ ] **Open the configuration.** Version 2.0.71 (December 16, 2025) added `/settings` as an alias for `/config`, so either command works.
- [ ] **Decide on prompt suggestions.** The same version put a toggle in `/config` for enabling or disabling them.
- [ ] **Learn the two accept keys if suggestions stay on.** As of 2.0.70 (December 15, 2025), Enter accepted a suggestion and submitted it at once, while Tab accepted it for editing.
- [ ] **Run terminal setup.** Version 2.0.74 (December 19, 2025) added `/terminal-setup` support for Kitty, Alacritty, Zed and Warp.
- [ ] **Choose syntax highlighting.** Inside `/theme`, ctrl+t turns it on or off. This shortcut also came with 2.0.74.
- [ ] **Set plugin updates.** Version 2.0.70 added an auto-update toggle for plugin marketplaces. The control is per marketplace, so one marketplace can update automatically while another does not.
- [ ] **Update a custom status line.** The status line input gained a `current_usage` field in 2.0.70, which enabled accurate calculations of the context window percentage.

The commands mentioned above are typed at the Claude Code prompt:

```text
/settings
/terminal-setup
/theme
```

If one of these options is missing, run `claude --version` in the shell and compare the result with the version given beside the item.